A team that knows Enterprise Frontier Safeguards (EFS, in beta) from Claude Platform may remember that Transcripts and Safety Cases can optionally stay out of the customer's bucket. That option does not carry over everywhere. Readable Transcripts and Safety Cases must use customer-owned storage, the same as encrypted Sealed Safety Data, when the workspace runs on Claude Models on Google Cloud (Anthropic managed).